A report with one tab per category of Claude rate limit can request each category separately from the Rate Limits API, at the organization or the workspace level. Model groups (`model_group`), batch (`batch`), and web search (`web_search`) are the categories that can return entries. Tabs for the Skills API (`skills`), Files API (`files`), and Token Counting API (`token_count`) stay blank: those values are accepted, but `data` is empty because the list endpoints don't return those limits. The category goes in the optional `group_type` query parameter.